**Q: I'm pulling a report from the Claude API's beta Organization API and hit `report_page_too_large`. My guess is that I should ask for less per request and paginate. Is that the fix?**

Yes, that is the fix. The `report_page_too_large` error, which comes with HTTP status 400, means that the page of the report you requested has more usage than one page can hold. Send the request again with a lower `limit`, then page through the rest of the report.

If your reporting job needs to react automatically, it can look for `error_code: "report_page_too_large"` in the error's details object, whose type is `BetaReportPageTooLargeErrorDetails`.